**If I change several fields on a Claude Tag Bundle credential and one gets rejected, none of the changes are saved, correct?**

Correct. With Update Bundle Credential in Anthropic's beta organization API, if any field is refused, no field is stored.

```
POST /v1/organizations/claude_tag/bundles/{bundle_id}/credentials/{credential_id}
```

The credential keeps its identifier through the change, and a field you leave out of the request is unchanged, so you need not resend fields that stay the same. The secret has its own rule: it is required if the update lets the credential match requests it did not match before or changes a setting in `auth`. A credential whose `read_only` is true is changed in claude.ai instead.